The Create Action URL endpoint of the Claude API answers a successful `enroll_end_user` request with status 200 and a JSON object like this example:

```json
{
  "expires_at": "2026-03-15T10:15:00Z",
  "type": "user_profile_action_url",
  "url": "https://platform.claude.com/user-profiles/enrollment/M3J0bGJxZ2ppMnptbnB1"
}
```

Here `url` is the link to give to the enrolling end-user, `expires_at` is when that link stops working, and `type` is the fixed object type.